**The Federation endpoints of the Claude API**

Among the organization endpoints of the Claude API is a set called Federation, which manages workload identity federation, abbreviated WIF. Its paths all begin with `/v1/organizations/`, and they fall into three groups according to the resource they act on.

The first group handles federation issuers, at `/v1/organizations/federation_issuers`. The second handles federation rules, at `/v1/organizations/federation_rules`. The third is nested beneath an individual rule and handles the workspaces attached to it, at `/v1/organizations/federation_rules/{federation_rule_id}/workspaces`.

Issuers and rules are symmetrical. Each supports five operations: create, list, get, update and archive. The workspace group is smaller, with three operations: add, list and remove. Together the groups make thirteen endpoints.

Twelve of the thirteen use either GET or POST. The exception is the operation that removes a workspace from a rule:

```
DELETE /v1/organizations/federation_rules/{federation_rule_id}/workspaces/{workspace_id}
```

No other Federation endpoint uses the DELETE method. This endpoint also carries two identifiers in its path, one for the rule and one for the workspace.

Authentication is identical across the three groups. A caller must present an OAuth access token that has the `org:admin` scope, whether the call only reads a list or changes a resource. Admin API keys are not accepted on any of these endpoints.